A Claude Code session set up for Haiku hands its planning to Sonnet, so an allowlist that blocks that Sonnet version changes which model plans. On Claude Platform on AWS and the Anthropic API, Claude Code picks the most recent Sonnet that `availableModels` permits, and falls to Haiku for plan mode when there is no qualifying version. The newer-Sonnet substitution depends on the list permitting the alias you selected, which here is `haiku`.